**Q: I signed in to my MCP server through another Inspector client. Do I need to log in again for mcpdo? And will it handle step-up later in the session?**

You don't need to sign in again. `mcpdo`, the experimental connection client in the `@modelcontextprotocol/inspector` package, shares `oauth.json` and the secret store with the other MCP Inspector clients. A server you've already authorized elsewhere connects without a prompt:

```bash
mcpdo connect my-server
```

Step-up is the limitation. OAuth in `mcpdo` runs at connect time, and mid-session step-up authorization is handled by the one-shot CLI (`mcp-inspector --cli`), not by `mcpdo`.